Smart status is a feature of Asana AI that uses Claude, Anthropic's AI model. It automatically drafts status updates, and those drafts identify risks, roadblocks and open questions. According to Anthropic's customer story on Asana, the feature works across projects, portfolios and goals in Asana's work management platform.